**If I rerun a Skills Cookbook cell, `download_all_files()` leaves my earlier files alone, doesn't it?**

It doesn't by default. In the Skills Cookbook from anthropics/claude-cookbooks, `download_all_files()` is the helper in `file_utils.py` that downloads generated files, and the guide `skills/CLAUDE.md` notes that files are overwritten by default. When a file already existed, the download summary marks it with `[overwritten]`, so you can tell which ones were replaced.

To keep existing files from being replaced, set `overwrite=False`. With that setting, the helper does not overwrite a file that is already there.